To have auto mode rely on the platform's server-side classifier when running Claude Code on Bedrock, Vertex or Foundry, a user of version 2.1.273 has to ask for it explicitly. That release made the local classifier the default on these platforms, and Anthropic qualified the change with the words "for now". The setting that switches to the server-side classifier is `CLAUDE_CODE_AUTO_MODE_SERVER=1`.